A medicinal chemist who already uses Claude during her working day wants to know whether there is an add-on that can estimate how a candidate molecule might behave as a drug. One option is Inductive Bio, a plugin listed in the Claude marketplace at claude.com/marketplace/plugins/inductive-bio. Its listing describes it as offering "State-of-the-art ADMET prediction models for drug discovery." ADMET is short for absorption, distribution, metabolism, excretion, and toxicity. The "state-of-the-art" wording is the listing's own description of the models. To get started, she opens the Inductive Bio listing page and selects the "Add to Claude" link shown there, which opens in a new tab.